**How does Holland & Knight get case evidence in front of Claude?**

The firm credited Everlaw. In a statement on Anthropic's Claude for legal teams page, Holland & Knight said it appreciated that Everlaw is working with Anthropic and offering access to its tool through an MCP. MCP stands for Model Context Protocol, the open protocol for bringing outside systems and data into Claude. The firm said it was applying Claude's capabilities across many litigation workflows and saw significant potential in realizing them in the right context. Everlaw, it said, "allows us to bring the right evidence into the equation."